PR Steward, a Claude Code feature, can be off for a repository or for a pull request author's GitHub account, which keeps it from starting. Ask an Owner or Claude Ship admin of your Claude organization to add the repository or to change which authors PR Steward works for. The author can confirm the cause at https://claude.ai/settings/claude-code#pr-steward. That settings page shows a banner when the organization has turned off PR Steward, and also when the GitHub account the author connected there is excluded.